Risk detection, the self-hosted Claude Managed Agents feature that checks agent sessions for risky acts, is unavailable in three setups. You can't use it with your own authorization service, on a server set up for several tenants, or on a server set up to reject calls with no workspace. A fourth setup behaves differently: when `inference.provider` is `gateway`, the **Risk detection** page still appears, but every check fails immediately.